Diego coordinates projects and has Claude update tickets through a connector in Cowork. He once approved the update tool a single time, but now every edit needs his approval, while lookups still run as before.

That pattern matches Cowork's "Always allow" option for connector tools being turned off. With the option enabled, members approve a connector tool that can make changes once and allow its later uses automatically. With it disabled for the organization, each use of such a tool requires approval. Read-only connector tools are unaffected in both cases.

His administrator can confirm the change in the Claude Compliance API, which records `org_cowork_mcp_always_allow_enabled` and `org_cowork_mcp_always_allow_disabled`:

```http
GET /v1/compliance/activities?activity_types[]=org_cowork_mcp_always_allow_disabled
```